Some of Claude's answers and drafts are ones a user may act on, such as a drafted proposal, pitch, plan, goal or email, a piece of advice, a recommendation, an estimate or a projection. A skill in the Claude marketplace is written to apply after a substantive response of that kind has been given. Its name is discernment-nudge, and it is one of the skills in the Document Skills plugin.